**Isn't a bigger model the only latency tweak that costs more?**

*My impression was that things like pre-warming or running subagents concurrently were free engineering tricks.*

They aren't free. For a Claude API application, eight latency levers (changes tried to shorten the wait) add cost:

- fast mode
- pre-warming
- a longer cache duration
- keep-alives
- hedged requests
- concurrent subagents
- a larger model
- a higher effort level

Weigh each one by putting today's cost per task beside what the lever would add, using current published prices and confirming that the lever is available to you. A cost limit applies to the total per task, so a paid lever can still fit "no extra cost" when savings elsewhere, such as fewer output tokens, cover it, provided the measured total stays within the limit and quality holds.